**Q: If I don't pass a scope to `connect()` in mcp-server-fhir, I only get read and search access, right? Also, our server might be on older SMART scopes.**

Correct. A scope is the set of permissions requested at the SMART login, and the default in mcp-server-fhir (part of Anthropic's `healthcare` plugin) is `user/*.rs`. It covers the whole panel with one login and allows read and search only. Writing needs a write scope such as `user/*.cruds` passed explicitly to `connect()`.

Older servers are handled by negotiation: when a server doesn't advertise `permission-v2`, mcp-server-fhir negotiates the scope syntax down from v2 to v1.